Paying the normal price is the trade an application makes to get an answer once the Claude API has rejected, with 400 errors, every retry that carried a refusal's credit token. The original request is sent to the other model again with the token left off, so cache read pricing from the credit no longer applies. That resend, used only if no server tools ran, is the third and final step of recovery for fallback credit, the beta behind `fallback-credit-2026-07-01`.